After an infrastructure team moved its login service to a new address and left a forwarding rule behind, an accountant's connection to the company ledger stopped working in Claude Code.

The ledger is an MCP server that uses OAuth for sign-in. Claude Code stopped an OAuth request for that server because an OAuth endpoint redirected it. The message takes one of two forms:

```text
Stopped an OAuth request, which can hold secrets: https://auth.example.com redirected it to https://other.example.com. Ask the owner of https://auth.example.com to remove that redirect.
Stopped an OAuth request: https://auth.example.com redirected it more than 5 times. Ask the owner of https://auth.example.com to fix those redirects.
```

The first form names where the request was redirected, and the second reports more than 5 redirects. The accountant asks whoever runs the first address to remove or fix the redirect, then tries again from `/mcp`.